Deleting the branch and trying again is now the worst outcome of a failed language migration, in Anthropic's view. The older risk was heavier: two codebases kept in parallel for quarters or years, possibly ending at only 90% parity and leaving more trouble than before the project began. That made such mega-projects a career risk for engineers. The comparison appears in Anthropic's July 2026 guide to running large code migrations with Claude Code.